To start a prototype for a book club's video meetups, Kofi copied a React Native project into a new folder. On launch he gets a red screen saying that a module cannot be found, and he wants to know why code that he never edited is failing.

The error comes from Metro, which cannot resolve `@zoom/react-native-videosdk`, the Zoom Video SDK package. The Zoom plugin for Claude, in the GitHub repository anthropics/knowledge-work-plugins, covers it in its React Native troubleshooting guide. The symptom is a red screen in `src/App.tsx` or the startup bundle.

The guide gives the root cause as a dependency that points to a relative local link, `../`, which does not resolve in a copied project layout. Copying the project changed what lies above its folder, so Kofi should look at how the dependency is declared and check whether it points to `../`.